**Q: Is there a way to stop Claude from running one of my Claude Code slash commands on its own?**

Yes. Add the `disable-model-invocation` field to the command's YAML frontmatter, the optional metadata block between `---` lines at the top of the command file. The frontmatter reference in the plugin-dev plugin's command-development skill (GitHub repository anthropics/claude-plugins-official) defines it as an optional Boolean whose default is false. Its purpose is to prevent the SlashCommand tool, through which Claude runs commands programmatically, from invoking that command. You switch it on like this:

```yaml
---
description: Approve deployment to production
disable-model-invocation: true
---
```

Since the field is not required, a command that omits it behaves as if it were set to false.